Regulated industries, strict data residency, and VPC-isolated workloads (those kept within a virtual private cloud) are the three cases where, according to Anthropic, it matters that AWS remains the sole data processor when a company builds with Claude. The path with that property is the one in which AWS itself serves the model. Its name is Claude on Amazon Bedrock.